**Briefing for Slack workspace owners: the Claude Tag channel-context beta**

*What was announced.* On August 13, 2026, Anthropic published a Claude changelog entry titled "Claude Tag now replies with the channel's context in mind." It describes a beta update under which Claude Tag, working in Slack, reads the whole channel before deciding whether to jump into a conversation.

*Who it applies to.* The entry names two account types, Team and Enterprise, and one surface, Slack.

*What improvement is claimed.* By Anthropic's account, the update left Claude Tag roughly 30% better at one particular judgment, which is telling when a response is wanted from when it should stay quiet. The number describes that respond-or-stay-quiet decision and was given as an approximation ("about 30%").

*What it means for limits.* Reading a whole channel involves more context than Claude Tag used before, and Anthropic addressed how that is counted. Its wording was: "The extra context doesn't currently count toward usage or spend limits on any plan." Two parts of that sentence matter for planning. "On any plan" means the statement made no exception by plan. "Currently" ties it to the time of the announcement, August 13, 2026, so it describes how the extra context was treated then and makes no promise about later dates. The sentence also concerns only the extra context added by this update.